Three weeks into waiting for the cloud department to create IAM roles, an airline's crew-training group still can't call Claude on Amazon Bedrock from its scenario-writing tool. Nobody in the group wants to look after AWS keys or account permissions.

Bearer token authentication fits this case. Bedrock accepts a bearer token, a single secret string, in place of AWS credentials. That suits corporate teams that need access without managing AWS credentials, IAM roles or account-level permissions.

The token reaches an Anthropic SDK in one of two ways. The group can put it in the `AWS_BEARER_TOKEN_BEDROCK` environment variable, which the SDK reads when it resolves credentials from the environment. Alternatively, code can hand the token to the client directly, as in Python:

```python
from anthropic import AnthropicBedrock

client = AnthropicBedrock(
    api_key="your-bearer-token",
    aws_region="us-west-2",
)
```